**The `path` of a download in the state report**

`path` gives a downloaded file's location in the state report of the browser toolset, a beta feature of the Anthropic Python and TypeScript SDKs. The SDK includes it only if two conditions both hold. First, the file policy has `expose_download_paths` (TypeScript: `exposeDownloadPaths`) set to true. Second, the file is located inside the download directory, set by `download_dir` (TypeScript: `downloadDir`). When either condition fails, the report leaves `path` out.